**My dashboard marks a custom tool call "approved" once a result with its call ID appears. A colleague says that's unsafe. Is he right?**

He is. In a Claude Managed Agents session with async tools, the agent runs scripts that make tool calls, and a script can send a custom tool's result itself if its calls can use a credential that the API accepts for sending results. A `user.custom_tool_result` therefore isn't proof that anyone approved anything.

The ID doesn't rescue the design. A result that appears before you send yours isn't yours, and for a later one the call ID doesn't show who wrote it. Keep your own record of the calls that your client allowed, and have the code that performs the action check that record.